Claude Whiteboards, Anthropic's beta shared board for brainstorming with a team and Claude, lets a user direct a question at one part of the board. The user does this by dragging a box around that part. Anthropic's changelog entry of November 10, 2026 puts the instruction in one line: "To ask about one part, drag a box around it."